**Cutting off Anthropic's access to your S3 bucket**

To finish retiring an Amazon S3 bucket from customer-owned storage in the Enterprise Frontier Safeguards (EFS) beta, you cut off Anthropic's access, and the method depends on your original setup. A CloudFormation deployment is handled through CloudFormation, a Terraform deployment through Terraform, and a custom setup through a deletion in your own tooling. In all three cases, the resources to eliminate are the IAM roles belonging to that bucket.